A consultant describes the report format to an agent in loose sentences and worries that the reply will arrive with a friendly introduction around the data. The Claude Cookbook vulnerability detection agent (Claude Agent SDK for Python, April 22, 2026) instead places the real schema in the prompt of its report `query()` call, next to the triaged findings:

```python
REPORT_PROMPT = f"""\
Convert the triaged findings below into strict JSON conforming to this schema.
Every field is required; use null for not-applicable. Respond with JSON only,
no surrounding prose or code fences.
## Schema
{json.dumps(REPORT_SCHEMA, indent=2)}
## Triaged findings
{triaged_text}
"""
```

`REPORT_SCHEMA` is a Python dictionary holding the JSON schema for the findings, and `triaged_text` is the triage step's output. The wording demands strict JSON only, every field present, and null where a field does not apply. The schema is given only as prompt text, so production code should validate the output with `jsonschema` and retry on failure.